`not_checked`, `not_sent` and `null` are the stand-ins that an AI security server uses for values it doesn't recognize in an Inference hooks frame. A `sensitivity_labels` object with an unfamiliar `type` is handled as `not_checked`, and a `content` object with an unfamiliar `type` as `not_sent`. New `source.client` values and unrecognized `reason` values are both handled as `null`. Inference hooks are available only to Claude Enterprise organizations.